**We already monitor our services in Google Cloud. Am I right that agents built with the Claude Agent SDK can report there using OpenTelemetry?**

That's right. According to the Anthropic and Google Cloud webinar "Claude on Google Cloud: Monitoring and Securing Agents at Scale," Anthropic's Claude Agent SDK emits OpenTelemetry traces and audit events into Google Cloud Observability. The on-demand session lists how the SDK does this among the things viewers will learn. Those traces and audit events relate to a question that the webinar poses for security and IT teams: how to trace and audit what an autonomous agent actually did.